Message threads help most in long agent loops. With this Claude Messages API beta, enabled by the `message-threads-2026-08-12` header and the `thread` parameter, the server holds the conversation for a short time and each later request brings only the new messages. Requests get smaller, and most of the validation and tokenization work covers the new turn instead of the entire history. Time to first token, the wait before Claude's reply begins, therefore stays lower and steadier as the conversation gets longer.